**Test plan: negative cases for a Managed Agents provisioning service**

Our service configures the `web_search` and `web_fetch` tools of Claude Managed Agents (beta header `managed-agents-2026-04-01`) and must relay API rejections to its callers. The suite has three groups.

**Group A: format and limits.** Send each bad setting through every request that validates web tool settings: create agent, update agent, and create or update a session with `tools` supplied. Expect a 400 `invalid_request_error`. The reference case puts an IP address first in the allowlist:

```python
{"name": "web_fetch", "allowed_domains": ["127.1"]}
```

The message identifies the list and the zero-based position: `allowed_domains.0: IP addresses are not supported; provide a plain hostname like "example.com"`. Repeat with an IPv4, an IPv6 and a bracketed address, all of which are refused in favor of the site's domain name.

**Group B: provider-dependent settings.** On the same four requests, expect rejection of:

1. An `allowed_domains` entry that Anthropic's crawler is not allowed to access.
2. A `user_location.timezone` that is not a valid IANA time zone name.
3. A `user_location.country` outside the search provider's support. Assert that the message ends in `user_location.country: not a country the search provider supports`.

**Group C: environment check.** This group needs a cloud environment with `limited` networking, whose `allowed_hosts` list also applies to the web tools. Session create and session update check `allowed_domains` against it. With `allowed_hosts` set to `["example.com"]` and an enabled tool allowing `docs.example.com`, expect a 400 error. With `["docs.example.com"]`, this check passes.